**Q: Our team is on Azure. What does the commerce-agents Agent SDK runtime need for Microsoft Foundry, and what do we put for the model?**

Start with `CLAUDE_CODE_USE_FOUNDRY=1`, then add either `ANTHROPIC_FOUNDRY_RESOURCE` or `ANTHROPIC_FOUNDRY_BASE_URL`. You can authenticate in two ways: with `ANTHROPIC_FOUNDRY_API_KEY`, or with Entra ID through the Azure default chain. For the model, use your deployment names, since those serve as model ids on Microsoft Foundry. Two optional variables, `ANTHROPIC_DEFAULT_SONNET_MODEL` and `ANTHROPIC_DEFAULT_OPUS_MODEL`, pin the deployment names that the Claude Code CLI uses for its Sonnet and Opus calls. In commerce-agents these all go into `options.env` before the client opens.